A weather-data startup plans two background agents, one on `claude-haiku-5-5` and one on `claude-opus-5-5`, that call a ticketing MCP server without borrowing an employee's login. The founder asks whether model choice limits this.

Workload authorization grants, which let an agent authenticate to an MCP server as itself, are in beta on every model through Managed Agents on the Claude API, so both agents qualify. The organization must request access, and requests need the beta header `managed-agents-2026-04-01`:

```bash
curl --fail-with-body -sS \
  https://api.anthropic.com/v1/vaults/vlt_011CZkZDLs7fYzm1hXNPeRjv/credentials \
  -H "Authorization: Bearer $(ant auth print-credentials --access-token)" \
  -H "anthropic-version: 2026-10-21" \
  -H "anthropic-beta: managed-agents-2026-04-01" \
  -H "content-type: application/json" \
  -d '{
    "display_name": "Tickets",
    "auth": {
      "type": "wag",
      "mcp_server_url": "https://mcp.example.com/mcp",
      "scope": "tickets:read"
    }
  }'
```

This cURL call adds a `wag` credential to an existing vault, using a token from CLI sign-in. Admin API keys aren't supported.